The `span.outcome_evaluation_ongoing` event signals that the grader of a Claude Managed Agents (beta) outcome is still running. The grader is the evaluator that scores the agent's artifact against a rubric, and this event is its heartbeat:

```json
{
  "type": "span.outcome_evaluation_ongoing",
  "id": "sevt_01ghi...",
  "outcome_id": "outc_01a...",
  "iteration": 0,
  "processed_at": "2026-03-25T14:02:10Z"
}
```

Nothing about the grader's thinking is included. Its internal reasoning is opaque, so the event conveys only that grading is in progress.